The owner of a small machine shop insists on a robot that reads job statuses off his vendor's screens, even after hearing that it is a poor choice. The custom-connector skill in Anthropic's Claude for Manufacturing plugin ranks ways of reaching a system on a seven-tier access ladder, and this approach is Tier 6, screen-level automation. The skill tells Claude to reach for it only when two conditions are both met. First, the customer explicitly accepts that it is fragile. Second, the customer confirms that it is permitted under their agreement with the vendor, since vendor terms of service frequently prohibit it. Claude is also told to be direct about the outcome: it should say plainly that the automation will break, and that it will break without a useful error. The shop owner hears that warning as part of the decision.